**Design note: placement rules for thinking blocks in a Claude API request**

A service that assembles the `messages` array for the Claude API has to respect three rules about where a `thinking` block, which carries Claude's reasoning, may appear and what it may carry. Breaking any of them gets the request rejected with status 400 and the type `invalid_request_error`.

*Role.* Thinking belongs to assistant messages. If history merging places a block in a `user` message, the API answers:

```text
messages.{i}.content: thinking blocks may only be in `assistant` messages
```

The repair is to return the block to the assistant message that originally held it.

*Cache breakpoints.* A breakpoint is marked with `cache_control`, and a thinking block doesn't accept that field:

```text
messages.{i}.content.{j}.thinking.cache_control: Extra inputs are not permitted
```

The builder should skip thinking blocks when it chooses a breakpoint and mark a later block. Nothing is lost, because the thinking that precedes the marked block is cached along with it.

*End of the request.* A request can't finish on an assistant message whose last block is thinking:

```text
messages.{i}: The final block in an assistant message cannot be `thinking`.
```

This often follows a response that was cut off and then appended to the history. The builder has two recoveries. It can add a `user` message after the assistant message, or it can delete the cut-off message and resend with a larger `max_tokens`.